When every Claude Code cloud scheduled task (research preview) in a Team or Enterprise organization has stopped running and nobody can create a new one, an organization-wide setting may be the reason. An Owner is able to disable the feature for all members at once, which halts tasks that already exist and blocks new ones. The control is the **Scheduled tasks** toggle, found under **Organization settings > Capabilities > Remote sessions**.